**`sshHostProgramsPreinstalled`: how the key reaches a device**

`sshHostProgramsPreinstalled` is the Claude Desktop key for SSH remote sessions on hosts where an administrator has already installed the remote server and Claude Code. It has one valid delivery route, which is device management. Claude Desktop ignores the key when it appears in the local configuration, in a bootstrap server's response, or in the Enterprise Admin Console. Begin the rollout with a single pilot device, meaning one computer that runs Claude Desktop, before sending the key to the rest.